**Two channels in a Linked billing approval**

An approval in Linked billing moves through three participants: the customer's browser, your back end, and `auth.claude.com`. Linked billing lets your product bill Claude API requests to a customer's own Claude organization. It belongs to Claude Platform OAuth, a Beta Service whose endpoints, parameters and behavior can change. The flow is easier to follow when its messages are sorted into those that travel through the browser and those that your back end sends directly.

The browser carries the click on the link button to your back end. It then follows a redirect to the approval page, where the person signs in, selects an organization and approves. Afterward it brings a code back to your redirect URI.

The direct channel is used twice. The first use is the pushed authorization request, a `POST` to `https://auth.claude.com/v1/oauth/par`. It exists so that the details of the approval go from your back end to `auth.claude.com` instead of through the browser. The redirect URL is left with two parameters, `client_id` and `request_uri`. The second use is the code exchange.

The work after a click has a fixed order:

1. Generate a `state` value and a PKCE code verifier, a random secret that proves your back end started the approval.
2. Send the pushed authorization request, whose response contains a `request_uri`.
3. Redirect the browser to `https://auth.claude.com/oauth/authorize` with your `client_id` and that `request_uri`.

The third step can't come earlier, because it needs a value that the second step returns.

When the browser returns with the code, your back end checks the callback's `state` and `iss` parameters. It then sends the code to `auth.claude.com` over the direct channel, receives the connection ID and the OAuth tokens, and stores them.